Texting a whole soccer league by mistake can't be undone. A youth sports app lets its agent request group messages, and the app's handler currently sends whatever the agent asks for. The developer wants each request checked first.

In Claude Managed Agents (beta), the server can check every call to a custom tool, an operation that the app defines and runs. Set the tool's `permission_policy` to `{"type": "auto"}`. The field is `permissionPolicy` in Java and PHP and `PermissionPolicy` in C# and Go.

```json
{
  "type": "custom",
  "name": "sms_send_group",
  "description": "Send a text message to every member of a team",
  "input_schema": {
    "type": "object",
    "properties": {
      "team": {"type": "string", "description": "Team name"},
      "text": {"type": "string", "description": "Message to send"}
    },
    "required": ["team", "text"]
  },
  "permission_policy": {"type": "auto"}
}
```

The app's code still performs the operation, so the handler has to change too: it must run only the calls that are allowed.